A 3D-printing bureau has a Managed Agents assistant with tools in two spots. A price-lookup tool runs through the TypeScript SDK's session tool runner, and a mesh-repair tool runs in a self-hosted sandbox on the shop's own machines. The developer times both with homemade wrappers.

The Python, TypeScript, and Go Anthropic SDKs can trace both with OpenTelemetry. They trace each tool that their session tool runner runs. In a self-hosted sandbox, their environment worker emits a span (a traced operation) for each tool that it runs, grouped under one `anthropic.environment.work` span per work item.

For the mesh-repair spans, she sets up SDK tracing in the process that runs the worker and allows network traffic from the sandbox to her observability platform or OpenTelemetry Collector. SDK tracing lists Managed Agents on the Claude API, Claude Platform on AWS, and Claude Models on Google Cloud (Anthropic managed).